**I've been passing just the agent ID when I open Claude Managed Agents sessions. How would I say which version of the agent I mean?**

Switch the `agent` field from a string to an object. On `POST /v1/sessions` (beta `managed-agents-2026-04-01`), that field accepts either shape. The short one, which you use now, is the bare ID:

```json
"agent": "agent_abc123"
```

The longer one has `type` set to `agent`, the same ID under `id`, and the version as a number:

```json
"agent": { "type": "agent", "id": "agent_abc123", "version": 1 }
```

Both are valid, so your existing requests don't need to change unless you want to name a version. In either shape the ID must belong to an agent that you created earlier with `POST /v1/agents`.